Before asking an assistant for anything about the office move, Gareth, a facilities manager, writes several paragraphs of background: who decided what, which vendors came up, which dates slipped. All of it has already been discussed in his team's office-move channel, so he is retyping what colleagues have said.

With Claude Tag, Claude works in the team's channels and threads, and it can already read the channels it is in. It therefore starts from the team's context. If Claude Tag is in the office-move channel, Gareth can tag it there and ask, "Draft an update for staff based on what we have decided so far," then correct the draft as needed. This relies on Claude being in that channel, which requires Claude Tag to be installed in the workspace, and on Gareth having access to it.